Uploading data by hand or describing the situation in the prompt is enough to use a Claude plugin, the group of files that teaches Claude a specific job. When a team would rather have Claude fetch data during the workflow and write its results back to the tool, the plugin needs connectors, which link Claude to those tools. How widely Claude looks is up to the user, who can ask for a broad search of the connected tool or name a specific location.